**Q: A check on our bot's pull request went red three days after the last push. The bot is listed, yet PR Steward stayed quiet. Why?**

The failure came too late for an automatic start. On github.com, Claude Code's PR Steward doesn't start by itself on a bot's pull request if no check failed in the 24 hours after the pull request was last opened, reopened, marked ready for review, or pushed to. If the push was the last of those events, a first failure three days later falls outside that window.

Start it by commenting on the pull request:

```
@claude steward
```

This assumes that the bot is listed in the `steward:` block of `.claude/skills/steward/SKILL.md` and that no PR Steward setting leaves the bot out.